The office manager of a property agency has been telling agents never to ask Claude to clear out messages, and hoping they remember. Their administrator, Femi, wants something firmer than a reminder.

Deleting mail is on by default in Claude for Outlook, and an administrator can turn it off by adding `disabled_features=mail.delete` to the add-in's manifest. The add-in then refuses two kinds of action in every permission mode, and users cannot approve them. One is moving an email, a draft, or a folder to Deleted Items or Junk Email, or to a folder inside either one. The other is deleting emails or drafts through the Microsoft 365 connector from inside the add-in.

The setting does not cover the Microsoft 365 connector used elsewhere, other connectors' delete tools, or retention policies. A `disabled_features` list from a bootstrap endpoint, Entra claims, or the Enterprise Admin Console replaces the manifest's list.